**How do I change which model Claude Code uses? And can I avoid choosing it again every time I start up?**

Inside a Claude Code session, run this command to open the model picker:

```
/model
```

Choose the model you want from there. If you prefer the same model in every session, set a default in the settings file `.claude/settings.json`, and you won't have to open the picker each time.

The two methods serve different needs. The `/model` command is for switching models interactively while you work, and the default in `.claude/settings.json` is for a standing choice that applies each time you start Claude Code.